**Design note: why a PHP worker resubscribes before it reads history**

Our PHP worker follows long Claude Managed Agents sessions (reached through `$client->beta` in the Anthropic PHP SDK) and sometimes has to rejoin one partway through. Each session has two views of its events: a paginated history and a live stream. The live stream carries only what happens after it opens, so the order of the two calls matters.

The worker subscribes first. The open stream buffers new events while the worker pages through the history, and tailing starts only when the history is done. An event can then turn up in both views, so the worker keeps an array keyed by event ID and drops repeats.

```php
$streamingClient = new GuzzleHttp\Client(['stream' => true]);
$stream = $client->beta->sessions->events->streamStream(
    $session->id,
    requestOptions: ['transporter' => $streamingClient],
);

$seenEventIds = [];
foreach ($client->beta->sessions->events->list($session->id)->pagingEachItem() as $event) {
    $seenEventIds[$event->id] = true;
}

foreach ($stream as $event) {
    if (isset($seenEventIds[$event->id])) {
        continue;
    }
    $seenEventIds[$event->id] = true;
    if ($event->type === 'agent.message') {
        foreach ($event->content as $block) {
            if ($block->type === 'text') {
                echo $block->text;
            }
        }
    }
    if ($event->type === 'session.status_idle' && $event->stopReason->type !== 'requires_action') {
        break;
    }
}
$stream->close();
```

Three smaller choices follow. The streaming Guzzle transporter is required for `streamStream()`, because PHP's default buffered PSR-18 client never returns on this open-ended stream; other calls keep the default client. The agent's words arrive as content blocks inside `agent.message`, and only blocks of type `text` are printed. Finally, idle does not always mean finished. An idle event whose stop reason is `requires_action` means the session is waiting for the worker, so the loop stays open. The sketch omits the answering code, but the real worker answers each paused call at its own event, including an unanswered `ask` found in the history.